A Claude Code plugin that works today can regress when you edit it or when a new model is released. An author may also want to know how consistently the plugin gets Claude to the correct result, and whether Claude would do as well without it. Teams that gate plugin changes in CI need a score to gate on. These needs are covered by plugin evals, which assume a working plugin or skill and are run with the `claude plugin eval` command.